After an office move, a facilities lead at an architecture firm can't tell which conference rooms already have phone service and which were missed. He wants both lists, then a way to fix the gaps.

Three Zoom Phone API operations cover this:

```
GET  /phone/rooms
GET  /phone/rooms/unassigned
POST /phone/rooms
```

The first, `listZoomRooms`, lists Zoom Rooms under a Zoom Phone license, which shows the rooms already covered. The second, `listUnassignedZoomRooms`, lists Zoom Rooms without a Zoom Phone assignment, which shows the ones missed. The third, `addZoomRoom`, adds a Zoom Room to Zoom Phone. Listing and adding share the path `/phone/rooms` and differ only in method, GET versus POST. All three use the base URL `https://api.zoom.us/v2` and appear in the Zoom plugin's Phone reference in anthropics/knowledge-work-plugins.